**Q: Which hurts my Claude Opus 5.6 bill more, long prompts or long answers?**

A: Token for token, long answers. Claude Opus 5.6 has a base price of $4 per million input tokens and $20 per million output tokens, which makes each output token five times as expensive as an input token. For example, 500,000 input tokens cost $2, and so do just 100,000 output tokens. If the work can go through the Batch API, both rates are discounted by 50%, to $2 per million input tokens and $10 per million output tokens. The five-to-one ratio stays the same under batching.